Pairing Claude's sandbox for running code with the current web tools on the Claude API narrows the version choice from three to two. Web search from `web_search_20260209` onward and web fetch from `web_fetch_20260209` onward set a floor on their code execution version, and `code_execution_20250825` falls below it. The required code execution tool version is `code_execution_20260120` or later, which includes `code_execution_20260521`.